`--method server-card/check <target>` runs the Server Card hosting checks in the MCP Inspector CLI and prints a per-check report without connecting to the server. The target is a card URL, an AI Catalog URL (any URL ending in `/.well-known/ai-catalog.json`), or a bare domain, whose catalog is looked up at `https://<domain>/.well-known/ai-catalog.json`. The first 20 cards a catalog lists are checked in turn, and any beyond them are reported as skipped.

```bash
mcp-inspector --cli --method server-card/check example.com --format json
```